Counting Anthropic's calls to your encryption key won't give you the number of requests that a Claude Platform workspace handled. Anthropic's calls do appear after the key takes effect, yet there isn't one for every request. That is the expected behavior of the audit log for a customer-managed key, the optional key from your own key management service that you can attach under Enterprise Frontier Safeguards, a beta feature.